Forty 3D printers in a workshop are managed by a Rust controller, and Claude (claude-opus-5-6) queries their status through the Claude API. Printers drop off the network at times. The developer searches the Rust SDK for a helper that would run those queries, catch the failures and report them to Claude.

Other languages have that helper. It is the tool runner, a beta feature of the Python, TypeScript, C#, Go, Java, PHP and Ruby SDKs, which catches a tool's exception and returns it to Claude as a tool result with `is_error: true`. The Rust SDK does not include one.

In Rust, tool errors are dealt with in the manual tool-use loop. The controller's own code handles tool calls, tool results and the conversation, including what happens when a printer fails to answer. The manual loop is also the approach suited to custom logging and conditional execution.